**Q: I'm writing tools with version 2 of the MCP Python SDK and I keep guessing at import paths. Do `ToolError` and `ToolAnnotations` come from the same module?**

They come from two different modules. In version 2 of the MCP Python SDK, the imports are:

```python
from mcp.server.mcpserver.exceptions import ToolError
from mcp.types import ToolAnnotations
```

`ToolError` lives in `mcp.server.mcpserver.exceptions`. A tool raises it to mark its result as failed, whereas a message returned as a plain string would come back as a successful result. `ToolAnnotations` lives in `mcp.types`, and you pass it to the tool decorator to describe the tool's behavior, for example `@mcp.tool(annotations=ToolAnnotations(read_only_hint=True))` for a tool that only reads data. Put both imports at the top of `server.py`.